**Question from a developer sketching a schema:** Is there a separate Claude Tag endpoint per credential kind, like one for Basic and one for OAuth? I'm not sure how the API knows what I'm sending.

**Answer:** One endpoint handles them all, and the required `auth` object identifies the kind. Set `auth.type` to the type's name, then place that type's secret and settings at the same level as `type`:

```json
"auth": {
  "type": "basic",
  "username": "YOUR_USERNAME",
  "password": "YOUR_PASSWORD"
}
```

Four values can be added, updated and deleted through the API: `bearer`, `basic`, `gcp_service_account_key` and `oauth2_jwt_bearer`. Each credential carries the settings for one of them. This is the Claude Tag API for Bundle credentials, currently in beta and available only to Claude Enterprise organizations.